Reading access logs during a pilot, Jonas notices that freshly installed copies of Claude Desktop call his configuration endpoint with no token at all. He suspects a bug and considers returning an empty success response to quiet the errors.

The request is expected. His endpoint is a bootstrap server, the HTTPS service that returns each user's Claude Desktop configuration. To fetch that configuration, the app sends one of two things: the signed-in user's bearer token, or request headers that the administrator configures. When no headers are configured and the user needs to sign in, the app first sends a request with no bearer token. Jonas's server should answer that request with `401`. A handler that verifies the token and returns `401` whenever verification fails already covers the tokenless case.